**In Claude API cache diagnostics, does `diagnostics: null` confirm a cache hit? I also sometimes see `{"cache_miss_reason": null}`, which I assumed meant the same.**

Neither one confirms a hit, and they mean different things. Cache diagnostics is the opt-in, server-side comparison of consecutive requests, offered where the platform has it.

- `diagnostics: null` means the comparison found nothing that diverged before the last cache breakpoint. The request may still have missed the cache.
- `{"cache_miss_reason": null}` means the comparison wasn't ready, so check the result on the next turn.

For evidence that tokens were served from the prompt cache, read `usage.cache_read_input_tokens` in the response. The `usage` fields are the ground truth on whether caching works.